**Sending Claude Code exports around a corporate proxy**

Corporate proxies are often unable to reach internal hosts, so the Claude Code HIPAA settings example routes exports directly to the organization's collector. It does so by listing the collector's host in both `NO_PROXY` and `no_proxy`. Those lists also hold `localhost` and `127.0.0.1`, which stop local HTTP MCP servers and other loopback endpoints from going through the proxy. One exception applies: if the collector is reachable only through the proxy, just the two loopback entries remain. The collector itself is set in `OTEL_EXPORTER_OTLP_ENDPOINT`.